To give Claude a tool backed by a TypeScript function, describe the input with Zod, put the logic in `run`, and list the tool in the `tools` array of the beta tool runner:

```typescript
import { betaZodTool } from "@anthropic-ai/sdk/helpers/beta/zod";
import { z } from "zod";

const anthropic = new Anthropic();

const weatherTool = betaZodTool({
  name: "get_weather",
  description: "Get the current weather in a given location",
  inputSchema: z.object({ location: z.string() }),
  run: (input) => `The weather in ${input.location} is foggy and 60°F`
});

const finalMessage = await anthropic.beta.messages.toolRunner({
  model: "claude-opus-5-6",
  max_tokens: 1000,
  tools: [weatherTool],
  messages: [{ role: "user", content: "What is the weather in San Francisco?" }]
});
console.log(finalMessage.content);
```

Awaiting `toolRunner` yields the final message, whose `content` holds the outcome. The Anthropic TypeScript SDK function that builds the tool is `betaZodTool`, imported from `@anthropic-ai/sdk/helpers/beta/zod`.